Showing your own video in the Zoom Video SDK for Web follows a fixed order. The app builds a client with `ZoomVideo.createClient()` and joins the session before anything else. It then calls `client.getMediaStream()`, begins capture with `await stream.startVideo()`, reads its user ID from `client.getCurrentUserInfo()`, and passes that ID to `attachVideo()` at 360P. The Zoom plugin for Claude wraps these steps in an example function named `startOwnVideo()`.

```javascript
stream = client.getMediaStream();
await stream.startVideo();
const currentUser = client.getCurrentUserInfo();
const videoElement = await stream.attachVideo(
  currentUser.userId,
  VideoQuality.Video_360P
);
```